Lacuna Research states two conditions that apply to every one of its tools. The connector's Claude marketplace listing says: "All tools are read-only and accessible without an account." Claude therefore uses the connector to search and read the Lacuna knowledge graph of machine learning and AI research, not to change it, and no account is needed to reach the tools.